**Q: My app never shows the model's thinking, so I only need to size the token limit for the visible code, right? This is a Java coding agent on Claude Opus 5.6.**

Hidden thinking still uses up the limit. On Claude Opus 5.6, thinking counts toward `max_tokens` even when it isn't returned to you, so a limit sized for the visible output alone can cut off a long turn.

For agentic coding, set the limit to 128,000 and stream the response. In the Java SDK the field is `maxTokens`, as it is in PHP. C# and Go use `MaxTokens`, and the API parameter is `max_tokens`:

```json
{"max_tokens": 128000}
```